**Q: With both "END" and "STOP" configured as cutoff strings, how do I branch on whichever one Claude actually wrote?**

Two fields in the Claude Messages API response give you this. First, `stop_reason` equals `"stop_sequence"` when Claude emitted one of the strings in your request's `stop_sequences` list. Second, the response's `stop_sequence` field tells you which one fired. Using the Anthropic Python SDK:

```python
response = client.messages.create(
    model="claude-opus-5-6",
    max_tokens=1024,
    stop_sequences=["END", "STOP"],
    messages=[{"role": "user", "content": "Generate text until you say END"}],
)

if response.stop_reason == "stop_sequence":
    print(response.stop_sequence)
```

Watch the spelling: the plural `stop_sequences` is the request parameter, while the singular `stop_sequence` names both the stop reason value and the response field.